**Avoiding paid explanations of failure**

Unusable input, such as a corrupted claim record, can lead to a long response about why the task can't be done, and those output tokens are billed. To prevent this on the Claude API, pick a distinctive token like `<CANNOT_REVIEW>` and tell the model to write it as soon as it sees that it cannot continue. Then add the identical string to the request's `stop_sequences`, which ends generation on its appearance. This technique is called a stop-sequence sentinel.